Just before signature, a compliance analyst named Kenji wonders whether the contract on his desk agrees with what the company's website tells the public about data.

Anthropic's claude-for-legal repository covers this in the dpa-review skill of its privacy-legal plugin, which includes a privacy policy consistency check. The reason is that a signed Data Processing Agreement (DPA) can't promise something the privacy policy doesn't cover, and vice versa. The check asks three questions. If the DPA commits to certain processing purposes, does the policy list them? If the policy says "we never sell data", does any DPA clause look like a sale under CCPA? If the policy names specific subprocessor categories, does the DPA's subprocessor list match? Claude flags mismatches. The skill notes that they usually mean the privacy policy is stale rather than the DPA wrong, but someone needs to fix one of them.